**`file_set_unavailable`**

`file_set_unavailable` is an error code on a `422` response from `GET /v1/compliance/apps/code/artifacts/{artifact_id}/versions/{version_id}`, the Claude Compliance API endpoint that downloads one version of an Artifact. It is returned when three things hold together: the request sets `multi_file_format=zip` to ask for a ZIP archive, the version has more than one file, and one of those files has a path the API cannot export. Do not retry the request.